**Checklist for reviewing Section 10.2 from the clinical-trial-protocol skill**

The clinical-trial-protocol skill in Anthropic's anthropics/healthcare repository gives Claude a target of about 400 lines for protocol Section 10, "Supporting Documentation and Operational Considerations." Within it, 10.2 Study Discontinuation and Closure gets 50 lines, between 10.1 Informed Consent Process (50 lines) and 10.3 Confidentiality and Privacy (40 lines). Section 10.2 has to cover two endings, and a reviewer can check a draft against both.

**Planned completion**
- The last participant completes the last visit.
- All data are collected and entered.
- All queries are resolved.
- The database is locked.
- Statistical analysis is performed.
- The final study report is prepared.
- Close-out visits take place at all sites.
- Study records are archived.

**Follow-up, data and reporting after early termination**
- Safety follow-up continues, either per protocol or on an abbreviated schedule.
- Adverse events are followed until they resolve or stabilize.
- Participants are encouraged to attend a final safety visit.
- Data up to the termination point are collected, and the database is locked.
- A final study report goes to FDA and the institutional review board (IRB).
- Results are posted on ClinicalTrials.gov under 42 CFR Part 11, if that rule applies.

Both lists include a database lock and a final study report. They differ in the cut-off: a completed study runs to the last participant's last visit, while a terminated study works with the data available at the point of stopping.